For Claude to reach an MCP server at `docs.<your-tunnel-domain>`, the tunnel has to know which address the name `docs` stands for, and the Kubernetes cluster must be able to connect to that address. In Anthropic's Helm chart for MCP tunnels, a research preview on Claude Platform, you declare one such mapping per upstream server under `gateway.config.routes` in `values.yaml`:

```yaml
gateway:
  config:
    routes:
      docs: http://docs-mcp.internal:8080
```